**Q: I've cut costs on plenty of systems, and you always grab the easy win first. For a Claude API agent that's obviously switching to a cheaper model, so why wouldn't I start there?**

Because that easy win caps what your product can do. The Claude Cookbook guide "Cost Optimization on the Claude API" agrees that model selection is the easiest lever to pull, yet places it last of seven because it directly constrains the intelligence of your product. The earlier levers (prompt caching, input token management, agent-loop efficiency, output token management and the Batch API) work on the architecture around the model. Once you reach the step called model selection and effort, the job is to find the cheapest tier that still clears your quality bar.